`usage_report/messages` and `cost_report` are the legacy reporting paths of Anthropic's Admin API. They remain supported, but no SDK wraps them, so they are called with raw HTTP:

```http
GET /v1/organizations/usage_report/messages
GET /v1/organizations/cost_report
```

The host is `https://api.anthropic.com`. Usage and cost data is also offered by the Usage and Cost Analytics API, which the SDKs do include, as `client.beta.organization.analytics.usage` and `client.beta.organization.analytics.cost`.